**Q: I'm writing my own eval runner in Python in place of the claude-api skill's `runner-scaffold.mjs`. Beyond the output files, which behaviors must carry over?**

Preserve the `--variant`, `--model` and `--reps` flags, rep-aware filenames with resume, backoff, a per-case wall-clock ceiling, and a failure sidecar. You also need a harness-integrity gate. Compute a sha over the runner file plus `_state.json.harness_paths`, and have the runner refuse to run on a mismatch until the user re-approves. That approval is the human user's to give and never a coding agent's, exactly as with the scaffold's `--approve-harness` flag. The same list applies to a Claude app eval runner in any other language.